Consider an agent on self-hosted Claude Managed Agents that works entirely through MCP tools. Reply after reply calls a tool, and neither a client nor a worker, the process behind tools like `bash`, answers in between. After the primary thread has produced 500 such consecutive replies, the server stops the turn. You can't raise or lower that number. The turn ends with `tool_use_limit_reached_error`, which also has a second cause: replies that ran out of room during a tool call.